**Where to define a blocking `PreSkillShellCommand` hook (Claude Code)**

A `PreSkillShellCommand` hook in Claude Code (v2.1.332 or later) checks injected commands, the shell commands that run while a skill loads. One that must block belongs in a settings file, such as managed settings, or in a plugin. The skill's own frontmatter is not dependable for this: its injected commands run without those hooks on its first load in a session and on loads inside a subagent. A forked skill's injected commands run without the hooks in its own frontmatter or in its subagent's definition.